Anthropic's clinical-trial-protocol skill flags as important that severity and seriousness are separate properties of an adverse event, writing "Severity (Grade) ≠ Seriousness (SAE)." Severity is the grade on the CTCAE v5.0 scale, and seriousness is whether the event meets a criterion for a serious adverse event (SAE). The skill's example is a Grade 1 reaction that requires hospitalization, which counts as an SAE.